**I'm only updating a session, not the agent itself. Does the thing about custom tools losing their permission policy apply to me in Claude Managed Agents?**

It applies to both. In Claude Managed Agents (beta), when an agent update or a session update sends a custom tool without its `permission_policy`, that tool's policy goes back to `always_allow`. Include the field on each custom tool in the request. The Java and PHP SDKs call it `permissionPolicy`, and the C# and Go SDKs call it `PermissionPolicy`. Take particular care with code that reads tools and then sends them back: check the outgoing request and confirm that each custom tool still carries its policy before the update goes out.